**Q: Our `devcontainer.json` has `ghcr.io/anthropics/devcontainer-features/claude-code:1.0`, so I told the team we're locked to one Claude Code version. But the version in our containers keeps changing. What am I missing?**

The `:1.0` tag doesn't lock Claude Code. That line refers to the Claude Code Dev Container Feature, which installs Claude Code into a dev container, and the version tag at the end pins only the feature's install script. The Claude Code release is independent of it.

Two behaviors explain the changes you see. The feature installs the latest Claude Code, and Claude Code then auto-updates itself inside the container by default. Pinning the CLI version and disabling auto-update are both possible, but they are configured separately from the feature's tag.